# JavaScript and Python compared in the sample `code-standards` skill

The `code-standards` skill belongs to `code-quality`, a made-up example plugin in the plugin-structure skill of the plugin-dev plugin (repository anthropics/claude-plugins-official). Its `SKILL.md` and its `references/style-guide.md` set some rules per language and others for all code.

| Topic | JavaScript/TypeScript | Python |
|---|---|---|
| Indentation | 2 spaces | 4 spaces |
| Variable names | camelCase (stated for JavaScript) | snake_case |
| Style-guide topics | Declarations, function style, async code | Import order, type hints |

Several rules in `SKILL.md` name no language. Lines stop at 100 characters, an opening brace stays on the same line (K&R style), and spaces follow commas and surround operators. Functions are camelCase and named as descriptive verb-noun pairs, classes are PascalCase, constants are UPPER_SNAKE_CASE, and module files use kebab-case.

On the JavaScript and TypeScript side, the style guide makes `const` the default, allows `let` where reassignment is needed and rules out `var`. It asks for function expressions to keep the style consistent and favors async/await over promise chains.

```javascript
const MAX_RETRIES = 3
let currentTry = 0

const calculateTotal = (items) => {
  return items.reduce((sum, item) => sum + item.price, 0)
}
```

On the Python side, imports run from standard library to third-party to local, and all function signatures have type hints.

```python
import os
import sys

import numpy as np
import pandas as pd

from app.models import User
from app.utils import helper
```

```python
def calculate_average(numbers: list[float]) -> float:
    return sum(numbers) / len(numbers)
```

For other languages the style guide gives only file references: `references/go-style.md` for Go, `references/rust-style.md` for Rust and `references/ruby-style.md` for Ruby.